**Advice column: "My Python SDK is pinned and I need the agent's files"**

*Question.* Our project uses Claude Managed Agents (beta) with an `anthropic` Python package older than 0.92.0, and we cannot upgrade this week. How do we get the text reports that the agent writes?

*Answer.* In a cloud environment the normal method is a Files API listing filtered by `scope_id`, which narrows results to one session and needs the `managed-agents-2026-04-01` header. The Python SDK types that parameter from version 0.92.0, and the TypeScript `@anthropic-ai/sdk` from 0.88.0, so your pinned version lacks it.

A workaround exists for an older SDK, and also for times when the endpoint returns an error. Send a follow-up `user.message` that asks the agent to `read` each file under `/mnt/session/outputs/` and return the contents. The file bodies stream back as `agent.message` text. Your reports qualify because they are text; the method does not handle other file types. It also spends output tokens, so treat it as a temporary measure and move to the Files API route after upgrading.

When you do upgrade, set `scope_id` (in REST, `?scope_id=<session_id>`) to the ID that `sessions.create()` returned, with no edits. An ID looks like `sesn_011CZx...`, and the API validates the prefix.

One check comes first: confirm where your tools execute. If the environment is a self-hosted sandbox on your own infrastructure, `/mnt/session/outputs/` does not exist and the worker uploads no deliverables. In that setup, give the full path of an output directory under the working directory in the agent's system prompt, and collect the reports from that directory yourself.